**We drive Claude Code headlessly and parse stream-json. How can we tell that an MCP config entry got dropped, and can we see subagents that other subagents launched?**

Claude Code 2.1.219 addressed both. The init event of the headless stream-json output gained `mcp_server_errors`, which lists the `--mcp-config` entries that config validation skipped. Runs in the terminal print a startup warning for the same situation.

For the second question, that version added nested subagent forwarding. Subagents spawned at depth 2 and deeper appear in stream-json when `--forward-subagent-text` is set, and they are keyed by the `tool_use` id of the Agent call that spawned them.